**Q: New to Claude Code here. Can one custom subagent run at a different effort level from the rest of my session?**

Yes. Open that subagent's definition and set the `effort` field in its YAML frontmatter, alongside fields such as `name` and `description`. The subagent, a specialized assistant that works in its own context window, then runs at the effort level you put there.

Two things can override the field. On Claude Code v2.1.292 or later, Claude can pass an `effort` parameter for a single invocation when you ask it to run a non-fork subagent at a specific level. The `CLAUDE_CODE_EFFORT_LEVEL` environment variable takes precedence over both that parameter and the field, so check whether it's set if your `effort` value seems to be ignored.